The Smart Embed postMessage Bridge Pattern, an example in the phone skill of the partner-built Zoom plugin, gives a timing rule in its operational notes: "Call APIs only after iframe readiness callback." Zoom Phone Smart Embed runs in an iframe that the host page controls through `window.postMessage`, and the example says reliability depends partly on strict initialization order. The host page should therefore wait until the readiness callback has fired before calling the APIs.